**Linear connector for Claude**

The Linear connector appears among the plugins in the Claude marketplace on claude.com, where its page carries an "Add to Claude" option. Its tagline reads "Manage issues, projects & team workflows in Linear." The listing explains that this management happens through natural language, so a person describes in ordinary words what they want done with issues, projects or team workflows in Linear, the project management tool that the connector works with.